**Alternative output formats in outreach-composer**

The outreach-composer skill in Anthropic's small-business plugin supports four output preferences beyond its default HTML visual artifact: docx, md, notion and canva. Claude delivers the same outreach sequence as a DOCX or markdown file, as a Notion page created via the connector (at a named destination, never overwriting), or as a Canva Doc created via the Canva connector (a new design each run, named with the date, with tables converted to lists). If Notion or Canva is not connected, Claude falls back to the visual artifact and says that is why. The recap and approval question always stay in chat.